**aizome and Apiiro**

aizome and Apiiro are Claude Compliance API integrations that show what is in use. aizome discovers and inventories how Claude is used across an organization, covering users, agents, projects, skills, MCP (Model Context Protocol) servers and connectors, and it produces audit reports. Apiiro uses the Compliance API activity feed to show active AI coding agents, MCP servers, skills and plugins, and correlates that activity with its software supply chain risk model to surface unsafe or unauthorized components.